**New hires never see the sign-in screen**

Mei, a platform engineer, likes to keep all configuration on the server. She added the sign-in settings for Claude Code to the central policy, yet new hires' laptops never open the company sign-in screen.

Her server is a Claude apps gateway, a self-hosted service between Claude Code clients and the model provider. She placed `forceLoginMethod` and `forceLoginGatewayUrl` in the gateway's `managed.policies[].cli` block. That block only reaches clients that are already connected, so a laptop that has never signed in can't learn the gateway's address from it.

The login keys belong in the per-OS managed settings file that she pushes to machines through MDM or directly on disk. With `"forceLoginMethod": "gateway"` and `forceLoginGatewayUrl` set there, `/login` opens on the **Cloud gateway** screen with the URL filled in, and the new hire presses Enter to connect.